Support engineers at Tomás's company type the same questions into his internal lookup tool all day, and each repeat triggers another call to turn the question into a vector. He wants the closest passages back without that duplicate work.

The `search(query, k=20)` method of `ContextualVectorDB`, a Python class in the Claude Cookbook contextual retrieval guide (published September 13, 2024), does both jobs. It embeds a new query with Voyage AI's `voyage-2` model and keeps the vector in the `query_cache` dictionary, so a repeated query reuses the stored embedding. Chunks are then ranked by dot product, highest first:

```python
similarities = np.dot(self.embeddings, query_embedding)
top_indices = np.argsort(similarities)[::-1][:k]
```

Each of the top `k` hits (20 by default) comes back as a dictionary with `metadata` and `similarity`. Calling `search` on an empty database raises `ValueError("No data loaded in the vector database.")`, so Tomás must load data first.